**Score meaning and direction in the page header**

The header of a hand-written eval or hillclimb page in the `claude-api` skill's tooling gains two extra duties once the page displays a score. It states what the score measures, and it states which way is better, up or down. These statements join the usual opening items: flow, cases x reps, grader and model where they exist, the build time, and a plain sentence about the page's contents.